### Why a Python Agent SDK search can show zero files yet have matches

A search result with a file count of 0 and an empty file list may still contain matches. This is normal for the Python Agent SDK's `Grep` tool in content mode, where `numFiles` is always 0 and the matching lines are in `content`. Count mode puts per-file counts in `content` instead, and only `files_with_matches` mode fills `filenames`. The dict shape stays the same while the optional keys vary with `output_mode`, so branch on `mode`.

```python
def grep_results(output):
    if output.get("mode") == "files_with_matches":
        return output["filenames"]
    return output.get("content")
```